Someone setting up an MCP tunnel on Claude Platform, a research preview feature, can pull an image under one name and then find its configuration under another. The image, the Compose service and the Helm container are all called `mcp-proxy`. The file inside the container is `/etc/mcp-gateway/config.yaml`, and the Helm values start with `gateway.config.*`, both reflecting the alias `mcp-gateway`. All of these point to one thing, the Anthropic component that routes requests to private MCP servers, whose canonical name is the proxy.